**Q: Is client registration mandatory before a self-hosted Claude Managed Agents deployment can exchange grants? I was about to generate a client secret.**

Register a client only if your authorization server requires one, and use `private_key_jwt` under the deployment's key set as the method. For workload authorization grants, the JWTs that the deployment trades for access tokens, the client follows these rules:

- Its ID is something other than the deployment's issuer URL.
- It is allowed only the JWT bearer grant type.
- Its assertion's `aud` is your authorization server's issuer URL.
- The assertion's `exp` is 150 seconds after its `iat`.
- Each `jti` is accepted once.

Give the client ID to the deployment's operator afterward.